**If my Inference hooks server never got a request for an upload, can I assume that file was blocked?**

No, a missing file frame can mean either outcome. File frames are the requests Anthropic sends your AI security server for uploads under file checks (beta, Claude Enterprise only), and some files never produce one:

- Anthropic can refuse a file without sending a frame, for example a file over your size limit.
- Anthropic can let a file proceed with no frame, for example one that no file check covers.
- If Anthropic has to send content and can't read the file, it sends no frame, and your organization's **Failure handling** setting decides that file.